**Q: Am I right that Zoom's Video SDK gives more control over look and branding than the Meeting SDK, but fewer built-in features?**

Yes, that matches the comparison in the `build-zoom-video-sdk-app` skill from the Zoom plugin in Anthropic's knowledge-work-plugins repository. The Meeting SDK delivers Zoom meetings, with either the default Zoom UI or a custom UI, limited branding customization, and the full set of Zoom features. The Video SDK delivers video sessions instead of meetings. Its UI is fully custom and you build it yourself, you get full branding control, and the feature set is core video features rather than full Zoom features.